Tomasz built an MCP server that runs on a sound engineer's own computer and organizes sample folders. He wants it in the Claude Connectors Directory, and his plan is to paste one privacy sentence into the product blurb.

That plan fails on two counts. The directory no longer accepts a local server packaged as an MCP Bundle (MCPB), and desktop extension listings are deprecated, so Tomasz distributes the server through the directory by including it in a plugin. A local connector must also supply its privacy policy in three ways:

* a "Privacy Policy" section in `README.md`
* a `privacy_policies` array in `manifest.json`, for `manifest_version` 0.2 and later
* HTTPS URLs to the privacy policies

A missing or incomplete privacy policy results in immediate rejection, so he adds all three before submitting.